**Claude Code and claude.ai connectors**

Claude Code can use the connectors you add in claude.ai. A connector links Claude to an outside app or service, such as an issue tracker, so Claude can find information and take actions there. These connectors are available in Claude Code in the terminal and in cloud sessions. The condition is that you sign in with your Claude account.